**Q: I'm new to custom agents. Claude Code resumed my session but says the agent it was running is no longer available. How do I get it back?**

You have three routes, depending on the cause:

* Re-create the agent file and resume again. It goes at `.claude/agents/<name>.md` in the session's project, or at `~/.claude/agents/<name>.md` for a personal agent.
* Resume with `--agent <name>`, naming an agent that does exist, to run the session as that agent instead.
* If the agent is project-scoped and you haven't trusted the session's original directory, run Claude Code there once, accept the trust dialog, and then resume again.

Until you do one of these, the session runs with the default tools and system prompt, without the agent's tool restrictions.